A team lead wants four colleagues to try out a new Model Context Protocol server through one shared MCP Inspector. Passing a token around feels like a chore, so she considers putting the Inspector on the office network with the login check switched off.

That plan combines two risky steps. The MCP Inspector binds `127.0.0.1` by default, so only the local machine reaches it. Its backend spawns processes, which is why exposing it to a network should be a deliberate decision. Hosting it for others is possible, for example by binding a specific address with `HOST=192.168.1.50`, but authentication must stay on in every hosting shape, whether LAN, reverse proxy or container. The variable `DANGEROUSLY_OMIT_AUTH` must not be set on anything reachable by anyone but you. Because her colleagues can reach the shared instance, she leaves that variable unset.